**Q: Setup token option on a Claude Enterprise MCP tunnel. Which certificates are my job, and where are the dates?**

Two tasks fall to you before expiry, and their dates live in different places.

The certificate authority (CA) that setup created has to be replaced before it expires. Its date is on the tunnel's page in claude.ai, which an Owner or Primary Owner opens from **Organization settings > Tunnels**.

The server certificate's date is in your install of the tunnel stack. A daily renewal signs a new one with the install's CA when 30 days or less remain, so your task is to check that this renewal runs. Renewal doesn't check the CA's expiry date, which means the second task can't stand in for the first.

Separately, replace the connect token before its date on the tunnel's page.